A bookkeeping agent closes a client's accounts month by month. The natural moment to condense the conversation is right after a month is balanced, never in the middle of matching invoices, and the developer wants to pick that moment.

Compaction on demand in the SDK's tool runner (beta) gives that control. The application calls a helper, and the runner compacts the conversation before its next turn. The name varies by language:

- Python: `compact_before_next_turn()`
- Ruby: `compact_before_next_turn`
- TypeScript, Java, PHP: `compactBeforeNextTurn()`
- C#, Go: `CompactBeforeNextTurn()`

The call needs a beta header.

The runner's other option, compaction at a token threshold, is switched on by a `compact_20260112` entry in `context_management`. The two don't mix: as long as that entry is there, the runner can't compact on demand. The bookkeeping agent should therefore leave it out and call the helper after each closed month.